# Troubleshooting: Claude Tag requests more tokens than expected

**Symptom.** An authorization server connected to Claude Tag logs a large number of JWT bearer grants, the requests in which Claude trades its identity token for an access token. There may be as many grants as API calls.

**Check the success response first.** An approved grant is a `200` with a JSON body like this:

```json
{"access_token": "<token>", "token_type": "Bearer", "expires_in": 3600}
```

`token_type` is optional and its case doesn't matter, so it is not the cause. The field to inspect is `expires_in`, which is a number of seconds. Claude caches the access token only when that value lies between 5 minutes and 1 day, with both ends included. When the value is below 300, above 86400, or missing, Claude exchanges a new token on every request to your APIs. The fix is to return a lifetime inside the range.

**Account for early renewal.** A cached token is reused until about 5 minutes before it expires. For tokens that live less than 10 minutes, reuse ends when half the lifetime has passed, so short lifetimes produce frequent grants even when caching works.

**Count the channels.** The cache is kept per channel, and a token obtained for one Slack channel is never used for another. Ten channels that call the API need their own tokens. The server may also see more than one grant for a single channel within one token's lifetime, which is normal.

**If the endpoint is overloaded.** After a refusal or any other failed exchange, the agent's request ends in an error and Claude waits a few seconds before trying the exchange again. The token endpoint can lengthen that pause by sending a `Retry-After` header on a `429` or `503` response.